The `single-agent-loop` skill in Anthropic's single-agent-loop-kit repository moves a multi-agent system toward one agent loop in stages, and one rule holds in every step: "One change per eval run." A change is one row of the worklist, such as one subagent folded, one pair merged or one subagent turned into a tool. The reason the skill gives is attribution. If two things change at once, nobody can say which one moved the score.